Hana manages a commercial cleaning business, and several clients haven't paid. Before she starts making calls, she wants to know who owes her and how long each bill has been waiting.

The Windsor.ai for Finance plugin for Claude has a command that produces this list:

```
/overdue-invoices
```

It shows unpaid and overdue invoices, organized by customer and age. The customer view tells Hana whom to phone, and the age view shows which invoices are oldest.

The command draws on QuickBooks or Xero. The plugin also works with Stripe, PayPal, Chargebee and Braintree, but `/overdue-invoices` names only QuickBooks and Xero as its data sources. Hana invoices her clients from Xero, so her records are covered.